Reading proxy logs for a pet-adoption matching service, a developer notices two puzzles. One failed Claude API call with a status that is normally repeated went out only once, and the pauses between other attempts vary in length.

Both patterns fit how the Anthropic TypeScript SDK (`@anthropic-ai/sdk`) handles retries. A response may include an `x-should-retry` header set to `true` or `false`. When it does, the SDK obeys that header rather than the status code, so a `false` stops a retry that the status alone would have triggered. For the pause between attempts, the SDK waits the time given in the `retry-after` header, or else it uses a short exponential backoff, meaning waits that grow with each attempt. The developer doesn't need to parse either header to get this behavior.